Connecting a source such as Slack or Microsoft Teams would let Claude find answers automatically the next time a plugin is customized, and Claude is sometimes instructed to tell the user so at the end of its summary. The note is conditional. It appears when Phase 1, which gathers context from company-internal knowledge MCPs, had none available, and when the user also answered one or more questions by hand. The rule is part of the cowork-plugin-customizer skill in Anthropic's knowledge-work-plugins repository.